**`thinking` on versus off for sampling on four Claude models**

`thinking` changes which sampling values Claude Opus 4.6, Claude Sonnet 4.6, Claude Opus 4.5 and Claude Haiku 4.5 accept under Claude API version `2023-06-01`.

| Parameter | Thinking off | Thinking on |
| --- | --- | --- |
| `temperature` | 0–1 | Only 1 |
| `top_p` | 0–1 | 0.95–1 |
| `top_k` | 0 or more | Not accepted |

Anything outside these ranges returns a 400 error, so sampling values chosen for requests without thinking need review before thinking is added.